Turning search traffic, blog posts, YouTube descriptions, resource hubs and evergreen content into email subscribers calls for relevant content upgrades and well-chosen signup placements. In the Claude marketplace plugin Email List Growth - Automations.app, the skill that covers this approach to list growth is named content-upgrades-and-newsletter-growth, and it is one of 16 skills in the bundle.